After a car-rental firm gave its fleet agent access to an MCP server, some sessions sat waiting while the Java supervisor showed no pending request. The supervisor's loop looked only at `event.isAgentToolUse()`.

On Claude Managed Agents, an MCP tool call can pause for confirmation just as an agent tool call can, but it arrives as its own event type. The loop needs a second branch that reads the MCP event, checks for the evaluated permission `ASK`, and answers with the call's ID:

```java
var ask = Optional.of(BetaManagedAgentsAgentEvaluatedPermission.ASK);

// inside the stream loop
if (event.isAgentMcpToolUse()) {
    var call = event.asAgentMcpToolUse();
    if (call.evaluatedPermission().equals(ask)) {
        client.beta().sessions().events().send(session.id(), EventSendParams.builder()
            .addEvent(BetaManagedAgentsUserToolConfirmationEventParams.builder()
                .toolUseId(call.id())
                .result(approve(event)
                    ? BetaManagedAgentsUserToolConfirmationEventParams.Result.ALLOW
                    : BetaManagedAgentsUserToolConfirmationEventParams.Result.DENY)
                .build())
            .build());
    }
}
```

The developer supplies `approve()`, which asks a person or applies a rule and denies when unattended.